**Following delegated work with hooks**

When a member of an agent team in Claude Code is on the verge of going idle, hooks under `TeammateIdle` run. The life of a subagent, which carries out a task in an isolated context, is marked at both ends: its spawning triggers `SubagentStart` and its finish triggers `SubagentStop`. Tasks get a similar pair. Creating one through `TaskCreate` fires `TaskCreated`, and marking one as completed fires `TaskCompleted`.